**Design Note: Final Authority in MCP and What Surrounds It**

The Model Context Protocol (MCP) project places final authority with its Lead Maintainers, a role commonly called Benevolent Dictator for Life (BDFL). A Lead Maintainer can veto any decision made by Core Maintainers, who drive overall direction, or by Maintainers, who look after specific areas such as SDKs. Lead Maintainers also appoint and remove Core Maintainers and act as administrators on all project infrastructure.

Several arrangements surround that power.

**Public reasoning.** Lead Maintainers are expected to articulate their reasoning in public.

**A shared forum.** Lead Maintainers are part of the Core Maintainer group, which meets every two weeks to discuss proposals and vote on them. When a proposal is smaller, the discussion and vote can happen on the maintainers' shared Discord server. Every three to six months, the Lead Maintainer, Core Maintainer and Maintainer group should attempt an in-person meeting.

**Written role definitions.** The Contributor Ladder is canonical for each role. It sets out requirements, responsibilities, privileges, the advancement process and the inactivity policy, and it defines the Member and Community Moderator roles as well.

**A second approval for governance changes.** The project's formal name is "Model Context Protocol a Series of LF Projects, LLC". A governance change approved under the project's governance document needs approval from LF Projects, LLC too. The policies that apply to MCP and its participants, trademark usage guidelines among them, are published at https://www.lfprojects.org/policies/.